**`claude mcp add --transport http`**

This Claude Code command adds a remote Model Context Protocol (MCP) server over HTTP. It takes a name for the server followed by its URL:

```bash
claude mcp add --transport http <name> <url>

# Connect to Notion
claude mcp add --transport http notion https://mcp.notion.com/mcp
```

HTTP servers are the recommended option for remote MCP connections, and HTTP is the transport with the widest support among cloud-based services.